Deepak runs sales for a services firm. Prospective clients keep asking how they can tell that his consultants are able to build working solutions with Claude, and he would like something visible to point to instead of a list of past projects.

A person who passes one of the role-based Claude certification exams gets a digital badge. According to Anthropic, the point is that a services firm can show that its practitioners "can design and deliver Claude solutions for clients." The badge goes to the individual who passes, and the exam behind it is proctored and identity-verified through Pearson Professional Assessments. For Deepak, the route is for his firm's consultants, as Claude Partner Network members, to pass an exam such as Claude Certified Developer: Foundations or Claude Certified Architect: Professional and then show the badges they earn.